Before an organization sets up and pilots unified Claude, the single experience for chat and Cowork, its reviewer is sent the guide and a date for the decision is agreed. An Enterprise Owner or admin doing those two things is working through the second stage of Claude Academy's four-stage collection "Move your organization to unified Claude." That stage is titled "Review security."